**Leaving callers in control of thinking failures**

Callers of a Claude API wrapper need two things when edited history invalidates a replayed `thinking` block: a way to choose the outcome and a way to learn that a failure happened. Silent recovery takes away the second, so any code that intercepts the 400, removes thinking and resends on the caller's behalf should record the action in a log. Strict key validation takes away the first: a schema that refuses keys it doesn't recognize blocks `thinking.block_binding`, and with it the beta option `prefix_mismatch_behavior: "drop_block"`.